`/security-review` is a Claude Code command that analyzes the changes on your current branch for security vulnerabilities. The code it examines is the diff between your branch and the default branch of the `origin` remote. It identifies risks such as injection, auth issues, and data exposure. Because the comparison depends on `origin`, the repository must have a remote by that name.

```text
/security-review
```